A developer at a ticketing startup supplies the certificate authority (CA) and key for a Claude Enterprise MCP tunnel. A replacement is due, and he has been piecing together OpenSSL flags from old shell history.

One OpenSSL 3 command creates a CA dedicated to the tunnel. Run it in a new, empty directory:

```bash
(umask 077; openssl req -x509 -newkey ec -pkeyopt ec_paramgen_curve:secp384r1 \
  -pkeyopt ec_param_enc:named_curve -nodes -sha384 -days 1825 -keyout ca.key -out ca.crt \
  -config <(printf '%s\n' '[req]' prompt=no distinguished_name=dn x509_extensions=ca \
    '[dn]' 'CN=MCP Tunnel CA' '[ca]' basicConstraints=critical,CA:TRUE,pathlen:0 \
    keyUsage=critical,keyCertSign,cRLSign subjectKeyIdentifier=hash))
```

It writes `ca.key` and `ca.crt` under `umask 077`, on the `secp384r1` curve, valid for 1825 days. The inline config names the certificate `MCP Tunnel CA` and sets its basic constraints, key usage and subject key identifier. Next, he adds the CA to the tunnel with an Owner.